Before a cleanup, an operations manager at a retail chain wants to know which Slack channels carry their own Claude configuration, as opposed to values handed down from higher levels. His contractor plans to fetch the effective values and subtract the inherited ones by hand.

No subtraction is needed. On the beta Claude Tag List Slack Channels endpoint of the Claude API (`GET /v1/organizations/claude_tag/slack_channels`), the optional boolean `include_inherited` decides what each channel's `settings` object contains. When it is `false` or left out, `settings` holds what each channel itself stores, so a request with only `slack_workspace_id` gives the manager his answer. The opposite case is `include_inherited=true`, where `settings` shows what applies after the levels above the channel are taken into account. The default view should not be read as the configuration in effect.